`anthropic-efs-review-removal` is the only source identity (the label naming a session's job) that can delete through the review role of a Claude Enterprise Frontier Safeguards (EFS) S3 bucket. Its S3 actions are limited to listing versions and deleting review cases, summaries and notices. `anthropic-efs-review-cases` and `anthropic-efs-review-responses` each hold all of the role's other grants. The review role can't read transcripts or write, change or delete your responses. The separate transcripts role uses `anthropic-efs-transcripts`, `anthropic-efs-transcripts-removal` and `anthropic-efs-transcripts-check`. It writes, lists and permanently deletes under `transcripts/`, with no ability to read a transcript.